**A small Python pre-flight check for CreateSession bodies**

Several rules for creating a session in Claude Managed Agents (beta, `anthropic-beta: managed-agents-2026-04-01`) can be tested locally before calling `client.beta.sessions.create`. This helper uses plain Python and inspects two optional fields.

```python
ALLOWED = {"user.message", "user.define_outcome"}

def check(body):
    events = body.get("initial_events", [])
    assert len(events) <= 50
    assert all(e["type"] in ALLOWED for e in events)

    if "budget" in body:
        cost = body["budget"]["max_list_cost"]
        assert cost["currency"] == "USD"
        assert isinstance(cost["amount"], str) and cost["amount"].isdigit()

check({
    "agent": "agent_abc123",
    "environment_id": "env_abc123",
    "initial_events": [
        {"type": "user.message",
         "content": [{"type": "text", "text": "Review the auth module."}]}
    ],
    "budget": {"type": "limit",
               "max_list_cost": {"amount": "2500", "currency": "USD"}},
})
```

The first half covers `initial_events`, which delivers events while the session is being created and starts the agent loop in that one call. The ceiling is 50 events. The allow-list has two entries because `system.message` and every tool-result event kind are not accepted in this field. Checking every entry is worthwhile because the API validates the list all-or-nothing.

The second half covers `budget`, a hard cap on what the session spends at list prices. `USD` is the sole currency, and `amount` must be an integer string. The helper cannot detect a unit mistake: the number counts cents, so the `"2500"` above caps spend at $25.00.

One more rule lies outside the helper's reach. A body without `budget` passes, since the field is optional, yet that session can never be given a budget afterward.